# Incident review: a batch worker that bypassed the EFS workspace

*A hypothetical, blameless review at a company that offers Enterprise Frontier Safeguards (EFS) to its customers on Claude Platform.*

**Summary.** A new background worker sent Messages API requests through a workspace where EFS wasn't on. Every request succeeded, so the error-rate alerts stayed quiet.

**Cause.** The worker authenticated with a Workload Identity Federation token. Its federation rule covered two workspaces, and the token exchange didn't set `workspace_id` to the EFS workspace. A Messages API request goes through whichever workspace its credential acts on, and a request through the wrong one can succeed without EFS.

**Why testing missed it.** The team had reused the exchange code from its onboarding service. That service holds a federation token with the `workspace:developer` scope, which is the workload credential for user profile and eligibility list calls. Those calls worked, and the team took that as evidence that the workspace choice was right for Messages API traffic too.

**Fix.** The worker now sets `workspace_id` in the federation token exchange.

**Follow-up on other services.** The team checked how each remaining credential picks its workspace:

- A reporting service holds a credential that is valid for more than one workspace. It now chooses the EFS workspace with a header:

```
anthropic-workspace-id: <workspace-id>
```

- A chat service uses a Developer API key for one workspace. The key's scope sets the workspace, so the team confirmed that the key was scoped to the EFS workspace.

**Process change.** Release sign-off no longer counts a successful Messages API response as proof that EFS applied. Reviewers check the credential type and its workspace setting.